**Q: Where's the point of no return in a Docker Compose restore of self-hosted Claude Managed Agents? I want to know before I start.**

A: The cutoff for going back to the new release is the database swap, the step where the restored database takes your current database's name. Until you swap, the backup sits in a separate database and you can return. Run this in the old Compose directory, where you work during the restore:

```bash
docker compose down
```

Then run this in the new Compose directory:

```bash
docker compose up --build -d
```

Use the same terminal you set up for the restore for both commands.